**Q: Claude API plan credits vs. the spend cap: same reset date?**

Not necessarily, because they follow separate clocks. A Claude Console organization's monthly spend cap resets on the first day of every calendar month. The API credits bundled with Claude Max, Ultra, and Team plans refresh on the plan's billing cycle instead, or monthly if the plan is annual. Suppose your Ultra plan renews mid-month: new credits land shortly after that payment is processed, while the spend cap still starts over on the 1st. Usage paid with the credits counts toward the cap, so keep both dates in view.